**Gmail connector for Claude: capabilities**

The Gmail connector links a Google account's email to Claude. With it, Claude can search your messages and answer questions from what it finds. It also takes actions in the mailbox: drafting, sending, replying to, forwarding and labeling email, moving email to Trash, and marking email as spam. These actions don't always wait for your confirmation. In some settings, such as the **Auto** permission mode, Claude can send and change email without asking you first.